`product_surface` is a string or `null` on each Compliance API remote session (Claude Enterprise only), and it identifies the product that created the session. The value `claude_projects` marks sessions in the new projects experience. The value `cowork_remote` marks Cowork sessions in the cloud, which include those started on claude.ai web or mobile and cloud runs of Cowork scheduled tasks. Claude Tag sessions started in Slack carry `claude_tag`.